**Q: I came across Voltn in the Claude marketplace. What is it, and what does connecting it do?**

Voltn is a European file sharing and collaboration platform, and its connector is listed in the Claude marketplace. According to the listing, the connector gives Claude secure access to your Voltn space, so you can work with your documents in natural language. The listing groups that work into four activities: searching, reading, organizing and sharing your Voltn files from Claude. It also names two conditions that apply throughout. Each user acts with their own Voltn permissions, and there is a full audit trail of the actions taken through the connector.